Priya, a backend engineer at an online tutoring company, is writing a small Linux program that joins a video lesson, and she does not know how her code will hear that the join worked or that a student arrived. The Zoom plugin in Anthropic's `anthropics/knowledge-work-plugins` repository answers this in its Linux Video SDK example, "Session Join Pattern". The example uses a delegate, an object whose methods receive the SDK's session callbacks. The header `BotDelegate.h` declares a class that inherits publicly from the SDK's delegate interface and overrides its virtual methods:

```cpp
class BotDelegate : public IZoomVideoSDKDelegate {
public:
    virtual void onSessionJoin() override;
    virtual void onSessionLeave() override;
```

Priya follows the same shape: she derives her class from `IZoomVideoSDKDelegate`, declares each callback with `override`, and writes the bodies in an implementation file, as the example does in `BotDelegate.cpp`.